A contributor to Anthropic's healthcare repository on GitHub (anthropics/healthcare) wants to know whether anyone has already tracked down South Dakota's Medicaid billing manuals before she spends an afternoon on it. The fraud-detection skill keeps that record in `state-policy/STATES.md`, a checklist for scraping state Medicaid policy documents.

Each state gets one row with a checkbox, the discovered index URL, a PDF count and access notes. The scraping loop picks the first row marked `[ ]`, discovers the index URL, scrapes policy-PDF links in Chrome, writes `<state>.json` as the fetch-reference source entry, and flips the box to `[x]`.

South Dakota's row is marked `[x]`, lists https://dss.sd.gov/medicaid/providers/billingmanuals/ with a count of 18, and notes that curl returns 200 with no login. Every row from South Carolina through the District of Columbia carries the same `[x]`.